**We keep our desired Claude Tag config in a repo. Should I script a settings audit to catch drift and see who caused it?**

A settings audit isn't the best fit for either half. To check Slack channels against configuration that you keep, sync settings from version control. To find out who changed a setting, use Claude Tag Activity Feed events. An audit through the Claude Tag API (beta, Claude Enterprise organizations only) answers different questions: which settings apply in a channel, which level each value comes from, and where Bundles, meaning named sets of access such as connectors and repositories, are attached.